The `claude-api` Agent Skill activates automatically in three cases. The first is code that imports an Anthropic SDK: `anthropic` for Python, or `@anthropic-ai/sdk` for TypeScript/JavaScript. The second is a request that Claude build, debug or optimize something with the Claude API, an Anthropic SDK or Claude Managed Agents (beta). The third is adding, modifying or tuning a model reference or a Claude feature in a file: prompt caching, adaptive thinking, compaction, tool use, batch, files, citations or memory.